**Passing tools on a beta Messages request in C#**

*I've used `ToolUnion` on non-beta Claude requests. What's the equivalent once I move to `client.Beta.Messages.Create`?*

Use `BetaToolUnion`. In a beta request with the Anthropic C# SDK, you set the `Tools` property of `MessageCreateParams` to a `BetaToolUnion` array that holds your tool objects:

```csharp
using Anthropic;
using Anthropic.Models.Beta.Messages;

AnthropicClient client = new();

var response = await client.Beta.Messages.Create(new MessageCreateParams
{
    Model = "claude-opus-5-6",
    MaxTokens = 4096,
    Betas = ["<beta-flag>"],
    Messages = [ new BetaUserMessageParam { Content = "..." } ],
    Tools = new BetaToolUnion[] { new BetaSomeTool { ... } },
});
```

`BetaSomeTool` is a stand-in, not a real class. Swap in the specific beta tool type that your feature uses and fill its properties where the braces show `...`. Likewise, `<beta-flag>` marks where the feature's actual beta flag belongs.